Code Mode, the Claude Code feature in which Claude writes JavaScript that makes several tool calls in one step, is experimental. It is off by default, so a session uses it only after someone turns it on. Because of its experimental status, Code Mode may change or be removed in any release of Claude Code. People who try it can share their feedback by running the `/feedback` command.